**Design note: where the user has control during a Claude Security plugin scan**

A scan by the Claude Security plugin is multi-agent work inside a Claude Code session. On a whole repository, by default, Claude agents map the architecture, search for vulnerabilities, and give every finding an independent review ahead of the report. The user has control at four points.

*The target.* Choosing the code is the user's responsibility. Scan only what you own or have permission to test.

*The request.* Entering `/claude-security` at the Claude Code prompt opens a menu with jobs such as **Scan codebase**, scanning a set of changes, and **Suggest patches**. The menu is optional. A job can be passed as arguments:

```text
/claude-security scan my branch
```

Plain language works as well, for example "scan the whole repo with the Claude Security plugin".

*The scope and the go-ahead.* With **Scan codebase**, the plugin first reads the repository and then offers all of it or a focused area. The answer "I don't know" hands the choice to the plugin, which picks a sensible default based on repository size. The run waits for confirmation. It may be long, may consume a significant number of tokens, and needs Claude Code to stay open to the end.

*The view of progress.* In a terminal session, the plugin's live view opens when the scan starts and shows a live map of the code. It is on by default and needs Claude Code v2.1.292 or later. The `/workflows` command in the terminal shows each stage. Output goes to a timestamped directory inside the folder where Claude Code was started.